`"response_inclusion": "excluded"` on the Claude API's web fetch tool removes nested `server_tool_use` and result block pairs from the response entirely. It affects fetches whose results were consumed by a completed code execution call in the same response. The value serves agentic workflows that don't need the raw page content, and it requires `web_fetch_20260318` or later.

```json
{
  "tools": [
    {
      "type": "web_fetch_20260318",
      "name": "web_fetch",
      "response_inclusion": "excluded"
    }
  ]
}
```